**Back-to-back system messages: checked one by one or together?**

*New to this. If I put two `role: "system"` messages in a row in a Claude Messages API request, does each one get validated separately?*

Consecutive system messages are evaluated as one group. When at least one of them carries content (`text`, `tool_addition`, or `tool_removal` blocks), the placement rules for content-carrying messages apply to the whole run. The group then cannot open the `messages` array. It must directly follow a `user` turn or an `assistant` turn ending in a server tool result, must precede an `assistant` turn or end the array, and cannot fall between a `tool_use` block and its `tool_result`. For example, an empty message that only sets the effort level normally has looser rules, but it shares the strict ones when placed beside a text system message.